A sales engineer at a software company has a prospect's security questionnaire open in one window and a half-finished search for the relevant internal policies in another. She wonders whether there is a Claude plugin built for this kind of work.

The Sprinto plugin, listed in the Claude marketplace at claude.com/marketplace/plugins/sprinto-mcp-plugins, covers it. According to its listing, Sprinto helps authorized organization users answer security questionnaires, search policies and evidence, and inspect compliance status. The same description extends to managing audits, controls, risks, vendors, people, policies, tasks, evidence "and much more."

The description names authorized organization users, so her access depends on being one of them. The listing also advises using plugins only from trusted developers, since Anthropic does not control which tools developers make available.